`handleOAuthCallback(code)` is an example function in the Authorization Patterns reference of the Zoom plugin for Claude. It exchanges an authorization code by sending a POST with axios to `https://zoom.us/oauth/token`. The params are `grant_type: 'authorization_code'`, `code` and `redirect_uri`. The client ID goes in as the auth username and the client secret as the password.

```javascript
const response = await axios.post('https://zoom.us/oauth/token', null, {
  params: {
    grant_type: 'authorization_code',
    code: code,
    redirect_uri: REDIRECT_URI
  },
  auth: {
    username: CLIENT_ID,
    password: CLIENT_SECRET
  }
});
```